`trigger_context.type: "manual"` marks a deployment run that a developer started by hand rather than through the cron schedule. In Claude Managed Agents (beta), a scheduled deployment normally starts agent sessions on a recurring schedule, and each attempt is logged as a deployment run. Calling the deployment's `run` endpoint creates a session immediately and writes a run carrying this manual trigger type. Developers use it to test a deployment before committing to its schedule. In the Python SDK:

```python
run = client.beta.deployments.run(deployment.id)
```